# Audit checklist: request code for older Opus models and Claude Sonnet 5

Shared request builders often keep options that newer models removed. Use this checklist when one codebase calls Claude Opus 4.6, Claude Opus 4.7, Claude Opus 4.8 or Claude Sonnet 5 through the Claude API. All four have a 1M context window.

**Thinking budgets.** Search for `budget_tokens`, the manual thinking budget. It is removed on Claude Opus 4.7, Claude Opus 4.8 and Claude Sonnet 5. The two Opus models support adaptive thinking only, and Claude Sonnet 5 runs it whenever `thinking` is omitted. On Claude Opus 4.6, adaptive thinking is supported and recommended.

**Sampling parameters.** Claude Opus 4.7 and Claude Opus 4.8 removed them. Claude Sonnet 5 rejects non-default values, and rejects any value on API version `2026-10-21`.

**Effort.** Allow `low`, `medium`, `high`, `xhigh` and `max` for Claude Sonnet 5.

**Large outputs.** Claude Opus 4.6 reaches 128K output tokens, but large outputs need streaming.

**Token estimates and images.** Estimates calibrated on Claude Sonnet 4.6 run low for Claude Sonnet 5, whose tokenizer counts about 30% more tokens for the same text. Claude Sonnet 5 has high-resolution vision (2576px) and a 128K output limit.

**Easy upgrades.** Claude Opus 4.7 callers can move to Claude Opus 4.8, the most capable Opus 4 model, with a model-ID swap and prompt re-tuning. The API surface is identical, and the 1M window carries no long-context premium on 4.8. The Python SDK's Models API confirms live limits:

```python
m = client.models.retrieve("claude-opus-4-8")
m.max_input_tokens   # context window (int)
m.max_tokens         # max output tokens (int)
```